An architecture diagram for a cycling-route service has an unfinished box labeled "Claude accounts," with three blanks: protocol, flow, and identity provider. The developer can't ask the team to review it until those are filled in.

The beta feature behind that box is signing in with Claude, which runs on Claude Platform OAuth. The protocol is OpenID Connect (OIDC). The flow is the authorization code flow with Proof Key for Code Exchange (PKCE), and each sign-in uses it. The OpenID provider is Anthropic. In practice, the route service sends a rider to Claude, receives a code after the rider approves, and exchanges that code for an ID token. Since the feature is prerelease software, the developer marks the box as subject to change: endpoints, parameters, and behavior can shift during the beta.